**If I add the Demographic and Health Surveys MCP to Claude, I can skip DHS registration and work with the respondent-level records directly, right?**

No. The Demographic and Health Surveys (DHS) MCP on the Claude marketplace exposes no individual-level survey records. It queries the DHS Program's public aggregate-indicator API, which means the answers it supports rest on aggregate indicators rather than on the records of single respondents. Access to DHS microdata, the individual-level data, remains governed by DHS's existing registration flow, and adding the MCP does not change that. Someone who needs microdata still goes through DHS registration.